**Working out the secret ID path under the Helm chart**

The path of the HashiCorp Vault secret ID on a Helm-installed, self-hosted Claude Managed Agents server follows from the key name in a Kubernetes Secret. A key called `secret-id` becomes the file `/run/cma-server/extension-files/secret-id`, because the chart mounts every key of that Secret as a file in the directory. That path is the value for `approle.secret_id_file` in the `secret_store` settings. For the mount to happen, the Secret has to be in the server's namespace and be named in the chart's `server.extensionFiles.secretName`.